A small team runs a customer-support bot for a furniture retailer. Every request resends the same long block of return policies and product details, and the monthly bill keeps climbing. The team's first idea is to move to a cheaper model and accept weaker answers.

Prompt caching, which caches context that repeats across requests, is the better first step. Claude Platform's cost levers include "free wins," which cut spend without touching quality, and prompt caching is the largest of them. In Anthropic's measurements it was usually the largest lever overall. Anthropic recommends it for any workload on any model.

The team should turn on prompt caching and trim unneeded tokens, which is also free. Because shoppers pause between messages, the team should count the gaps between requests before picking the cache duration. Setup, lifetimes, and diagnostics are covered at https://platform.claude.com/docs/en/build-with-claude/prompt-caching.